**Describing headerless video to ffmpeg and ffplay**

Three properties of a raw Zoom video file have to be declared on the command line. The absence of a container is declared with `-f rawvideo`, the I420/YUV420 planar layout with `-pixel_format yuv420p`, and the frame dimensions with `-video_size WxH`, such as 1280x720. They combine like this in a conversion to MP4:

```cmd
ffmpeg -video_size 1280x720 -pixel_format yuv420p -f rawvideo -i output.yuv -c:v libx264 output.mp4
```

The flag meanings are set out in the zoom-meeting-sdk-windows skill for the Zoom Meeting SDK for Windows, in the Zoom plugin of anthropics/knowledge-work-plugins.